**Q: Our dashboard shows zero `storage_not_approved` errors this month, so every customer profile in our EFS workspace must be approved. Right?**

That conclusion doesn't hold. In a workspace with Enterprise Frontier Safeguards (EFS) on, some requests from an unapproved user profile might not be refused. An error count of zero therefore can't prove that all profiles are approved, and approval errors such as `storage_not_approved` shouldn't serve as your way of finding unapproved profiles.

The requests that get through aren't outside EFS, either. EFS still applies to them, and the workspace's bucket holds their safety data. Treat a 400 approval error as a problem with that request to fix, and don't build approval tracking on top of it.